**I figured I'd scrub names and emails from my captured conversations before running the preserved-thinking tools. Any problem with that?**

Yes, scrubbing breaks the measurement. On Claude models with preserved thinking, such as Claude Fable 5.1, a `thinking` block's `signature` records the conversation that produced it, and the Claude API's check compares the bytes you send back. Replacing text in an earlier message is itself an edit to the history, so a redacted capture no longer tells you what your harness did. A usable capture is therefore the conversation exactly as your end users had it. Protect it through handling: store it outside version control, analyze it on a machine that may hold that data, and delete it afterwards.